An office manager orders a staff-meeting deck without naming a typeface. Some computers in the building run older Office versions, and he assumes Claude will simply pick whatever new PowerPoint files use.

That font is Aptos, Office's post-2023 default, and the pptx skill in Anthropic's anthropics/skills GitHub repository tells Claude never to default to it. The skill gives two reasons. Aptos has no metric-compatible substitute, meaning a stand-in with matching character widths, in the environment where the skill's LibreOffice-based visual check runs. It is also missing from older Office installs. The skill therefore calls it "unreliable on both ends."

When the user has not specified a font, the skill prefers safe-list fonts such as Calibri or Arial for body text.